**`Invalid marketplace source format`**

Claude Code returns this error, or the alternative wording `That isn't a marketplace source`, when the source of a marketplace (a plugin catalog) matches none of the accepted forms. Three commands can produce it:

```text
/plugin marketplace add <source>
claude plugin marketplace add <source>
claude plugin install <plugin> --marketplace <source>
```

Retype the source as one of these four:

* A GitHub `owner/repo` shorthand
* An `https://` or `http://` URL
* A `user@host:path` SSH URL
* A local path starting with `./`, `../`, `/`, or `~`